**Q: We've got Zero Data Retention on Claude in Azure Foundry. How do we get at the Mythos-class models from our existing subscription?**

You need a different subscription for that. With Claude in Azure Foundry, retention is configured for each Azure Subscription. Covered models, which are Mythos-class models and future models with similar capabilities that Anthropic designates, require prompts and outputs to be retained for 30 days.

An organization that has Zero Data Retention configured therefore has to create a separate Azure Subscription and use that one to access covered models. This differs from the direct Claude API, where retention is switched on workspace by workspace.